# How to try `computer_toolset_20260801` in the computer use reference implementation

Anthropic's computer use tool lets Claude operate a desktop through screenshots, mouse actions and keystrokes that your application carries out. To see the whole arrangement working before you write your own, use the reference implementation, a complete working example.

**1. Find the project.** It is the `computer-use-demo` directory of the `anthropics/claude-quickstarts` repository on GitHub: https://github.com/anthropics/claude-quickstarts/tree/main/computer-use-demo.

**2. Learn its four pieces.**

- `computer-use-demo/Dockerfile` defines a containerized environment suitable for computer use.
- `computer_use_demo/tools` holds the implementations of the computer use tools.
- `computer_use_demo/loop.py` is the agent loop, the program that calls the Claude API and runs the tools Claude requests.
- A web interface covers the container, the loop and the tools.

**3. Note where everything runs.** The reference implementation places the entire computing environment inside a Docker container, for security and isolation. Port mappings on the container let you view the environment and interact with it.

**4. Pick a model first.** The toolset `computer_toolset_20260801` needs a model that supports it, such as Claude Opus 5.6 (`claude-opus-5-6`). Claude Opus 4.7, Claude Opus 4.6, Claude Sonnet 4.6 and Claude Opus 4.5 won't serve here, because they support computer use only through `computer_20251124`, an earlier tool version that requires a beta header.

**5. Select the toolset.** With a supporting model chosen, open the sidebar of the web interface and select `computer_toolset_20260801` under **Tool Versions**.

**6. Give Claude a task that needs a desktop.** A prompt such as "Save a picture of a cat to my desktop." exercises the loop, the tool implementations and the container together.